**Thinking vanished after I changed the setting mid tool loop**

*My agent on the Claude API changes the thinking setting partway through a tool loop, right when it sends a tool result back. That request returned no thinking block and no error either. If the change were a problem, wouldn't I get a 400?*

Not necessarily. When the thinking setting changes during a tool loop, the Claude API can drop thinking for that request and report no error, so a successful response doesn't prove that thinking ran.

Hold the setting steady until the tool loop is finished, and make the change between turns. Keep caching in mind as well: `thinking.type` is part of the cached prompt, so changing it can make cached content stop matching.